"Build it" is the last of the three steps that Anthropic lists for Claude 3D Builds, the beta feature in which Claude designs a 3D model of an object a user describes. This step gives the user parts and step-by-step instructions. It covers exporting files for 3D printing, and Claude can also help the user build with other materials, including by providing printable templates.